Notes inherited from another team describe how their Kubernetes pods sign in to Claude, and a developer at a meal-kit company hopes to reuse them for a Lambda function that rewrites cooking steps.

The notes won't carry over if they describe the Kubernetes projected-token path. Workload Identity Federation (WIF), in which a workload exchanges a signed identity token for Claude API access, offers two paths on AWS. The projected-token path works only inside a pod. A Lambda function, an EC2 instance, or an ECS task therefore calls the AWS STS `GetWebIdentityToken` API, which works anywhere the workload has AWS credentials.

Only an EKS workload gets a choice. STS is the recommended path there as well, while the projected-token path takes fewer configuration steps. For the cooking-step function, the developer enables outbound web identity federation in the AWS account and allows its IAM role `sts:GetWebIdentityToken`.